"At most one" and "exactly one" are different limits on tool calls in a Claude API response. The stricter one depends on forcing a call with `tool_choice` `any` or `tool`, so it is gone on models that reject forced tool use, such as Claude Opus 5.6 and Claude Fable 5.1. There, a response can be capped at zero or one call, and code that needs a call has to check for it and retry. The cap comes from `auto` plus `disable_parallel_tool_use`.

```json
{"type": "auto", "disable_parallel_tool_use": true}
```